"Setup repairs" names a pair of corrective actions for MCP tunnels in Claude Enterprise: a repeat run of setup, and revocation of an unused CA (certificate authority). Setup is performed by `setup`, a component of the tunnel stack. On each run with a setup token, `setup` connects to `api.anthropic.com` over TCP port 443. If the organization has a Claude IP allowlist, Anthropic checks the egress address when setup runs, and setup fails with 403 when that address is missing from the allowlist.